# Command card: the claude-api skill

This card collects the commands for obtaining and running `claude-api`, the Agent Skill that gives Claude current reference material for the Claude API, the Anthropic SDKs and Claude Managed Agents (beta).

**Already in Claude Code.** Nothing has to be installed, as the skill is bundled. It switches on by itself when the project imports an Anthropic SDK or when you ask Claude to help build something with the Claude API. To call it deliberately, type:

```text
/claude-api
```

**Install with `npx`.** The skill's source lives in the Anthropic skills repository at github.com/anthropics/skills. One shell command installs it from there:

```bash
npx skills add https://github.com/anthropics/skills --skill claude-api
```

**Install as a Claude Code plugin.** Give Claude Code this request in plain language:

```text
Install the claude-api plugin from the anthropics/skills plugin marketplace
```

The manual equivalent is two commands, with the marketplace added first:

```text
/plugin marketplace add anthropics/skills
/plugin install claude-api@anthropic-agent-skills
```

The names differ between those lines: the marketplace is added as `anthropics/skills`, while the plugin is installed as `claude-api@anthropic-agent-skills`.

**Migrate to a newer Claude model.** The `migrate` subcommand takes a prose request, and the scope named in that request sets how much code is covered.

| Scope | Command |
| --- | --- |
| Whole project | `/claude-api migrate this project to the latest Claude Opus model` |
| One directory | `/claude-api migrate everything under src/ to the latest Claude Opus model` |
| Named files | `/claude-api migrate apps/api.py and apps/worker.py to the latest Claude Opus model` |